Spend limits and workspace rate limits are the safeguards recommended for Claude API organizations that have custom rate limits. Spend limits are set in the Claude Console on the Billing page (platform.claude.com/settings/billing). Workspace rate limits are set on the Rate limits page (platform.claude.com/usage/limits). Together they guard against unexpected usage caused by a leaked API key or an errant script. Organizations on standard rate limits are advised to configure auto-reload instead.